Pinning build environment versions in continuous integration (CI) and documenting the exact toolchain used for the release branch is the advised response to a build caveat in Zoom's Electron Meeting SDK. The sample package notes mention build issues with newer Python, related to distutils, and suggest older Python versions. The caveat and the pinning advice are recorded as the fourth item on "Deprecated and Contradictions", a troubleshooting page in the Zoom plugin for Claude.